The official SDK, cURL, and the `ant` CLI are the three ways to call a self-hosted Claude Managed Agents server from code or a shell. All three work because the server has the same API as Anthropic's hosted Managed Agents service. Each needs your server's address as its base URL and a server API key as its credential. The server also comes with a console, which covers creating agents and running sessions in a browser.